A team that wants to begin constructing a workflow in which Claude classifies and routes customer support tickets, and also wants to assess how well that workflow performs, can start both activities in the same tool. The address is https://platform.claude.com/dashboard, and the tool there is the Claude Console.